**Update Workspace Member (Claude API, beta)**

Update Workspace Member is a beta endpoint in the organization part of the Claude API. It changes the workspace role that a User holds in a Workspace. The caller names the Workspace and the User by their IDs in the URL path and sends the new role in the JSON body as `workspace_role`. A successful call returns a `BetaWorkspaceMember` object describing that membership.